**Design Note: Serving a Frequently Cited Report over MCP**

*Situation.* Users of an application often ask Claude about the same report, and the report's text rarely changes. The application gets its data from a Model Context Protocol (MCP) server. The question is whether the report should be offered as a resource (data exposed for direct inclusion in prompts) or through a tool (something the model calls).

*Decision.* The report is exposed as a resource. It matches the three conditions under which MCP resources are particularly useful: the content is static or semi-static and frequently referenced, fewer API calls are wanted, and the text should be immediately available in the prompt context.

*Alternative considered.* A tool would be the better choice for a dynamic operation, or if the AI had to decide from the conversation context whether to access the report. Neither applies when the user names the report directly.

*Message flow.* The application's MCP client sends a `ReadResourceRequest` to the MCP server. The server replies with a `ReadResourceResult` containing the resource data, and the application code puts that data directly into the prompt.

*Inspection.* The server's resources can be read in the Resources tab of the MCP Inspector. The Claude Academy example server shows what such a read looks like: `docs://documents/report.pdf` comes back with the mimeType "text/plain" and the text of the report.